**Q: I'm happy using Claude Code in the terminal. What do I gain by linking it to the VS Code extension?**

Connecting the Claude Code CLI to the Claude Code VS Code extension gives you two things. First, diffs open in the VS Code editor. Second, Claude can read the errors and warnings that VS Code reports.

You need both the extension and the standalone CLI installed, since the extension doesn't provide the `claude` terminal command. Running `claude` in VS Code's integrated terminal makes the connection automatically. In an external terminal, start `claude` in the folder that's open in VS Code, type `/ide`, and choose VS Code.